**We don't want a pull request out of our `/claude-api hillclimb` run. Does that mean there's no written summary at the end?**

There is still one. The closing deliverables of a hill-climb, the loop that tunes a Claude-powered app against a fixed eval, include a short text report whichever way you go. When a PR is wanted, the report goes in the PR description. In your case it is written as a markdown file.

The text report is a companion to `report.html` and does not replace it, so expect both. It covers items such as the headline test-score delta, a per-round table and the changes currently applied to the codebase, and it points to `report.html` for transcripts or trace files and case-level results.